**Q: File resources and memory stores both go in `resources`, so they follow the same rules about when I can attach them, right?**

They share the array but not the timing. In Claude Managed Agents (beta), a memory store, which is a collection of text documents that persists across sessions, is attached by listing it in the session's `resources` array when you create the session. Unlike file resources, memory stores can be attached only at that moment. Adding a store to a running session is not supported, and neither is removing one. Your application therefore has to decide which stores a session needs before it makes the create call. If the set of stores has to change, the next session you create is where the change takes effect.